A furniture retailer tags its product photos and descriptions on Claude Fable 5.2 by submitting bulk jobs through Message Batches, roughly half an hour apart, each with the same long tagging manual. The team heard that an empty "touch" request can keep the manual stored cheaply.

That technique is the prompt cache keep-alive: re-sending the previous request with `max_tokens: 0` to refresh a 5-minute entry. On Claude Fable 5.2, Claude Fable 5.1 and their Mythos counterparts, `max_tokens: 0` is rejected inside a Message Batches request and also with structured outputs (`output_config.format`). Streaming can simply be switched off for a keep-alive, but these two kinds of request can't be reshaped that way.

To bridge 5-60 minute gaps here, use the 1-hour TTL (time to live), whose write costs 2× the base input price:

```json
"system": [
  {"type": "text", "text": "<tagging manual>", "cache_control": {"type": "ephemeral", "ttl": "1h"}}
]
```